**View-only rights for a workspace picker**

*My tool shows a dropdown of workspaces on Claude Platform on AWS, then loads details for the chosen one. No edits. What should its role have?*

It needs two read actions. `ListWorkspaces` authorizes `GET /v1/organizations/workspaces`, which fills the dropdown. `GetWorkspace` authorizes `GET /v1/organizations/workspaces/{id}`, which loads the selected workspace.

Watch the resource on the first one. `ListWorkspaces` is account-scoped, so grant it with `Resource: "*"` and not with a workspace ARN. You can omit `CreateWorkspace`, `UpdateWorkspace`, and `ArchiveWorkspace`, since those are the write actions and a read-only tool doesn't call them.